**Self-test: withheld instructions in Compliance API user preferences**

These questions concern `GET /v1/compliance/organizations/{org_uuid}/user_preferences`, a beta endpoint for Claude Enterprise organizations. Each record has a `user` object (`id`, `email_address`) and two account-level texts: `conversation_preferences`, which is **Instructions for Claude** in claude.ai, and `cowork_global_instructions`, which is **Global instructions** in Cowork. A domain claim asks people to move their personal account's data into an organization or to start fresh without it.

**1. A member ignored a domain claim until its deadline passed. What does the endpoint return?**
Both values are withheld. Choosing to start fresh has the same effect. The default list omits the member, and `include_unset=true` shows `null` twice.

**2. A member began moving personal account data into an organization in August 2026 and never finished. No domain claim was involved. Is anything withheld?**
Yes. A move started before September 1, 2026 (UTC) counts whether or not it finished and whether or not there was a claim.

**3. That move targeted an organization outside your parent organization. Does the answer change?**
No. The claim or move can involve any organization.

**4. The member writes new Cowork instructions today. Will they appear?**
No. The endpoint keeps treating this member as having no instructions.

**5. Which response field distinguishes withheld from never set?**
None does. An absent member or a `null` is not evidence that the person has no instructions.

**6. A member with visible instructions belongs to two Claude Enterprise organizations. How do the two results compare?**
The text is identical under both, because the settings are stored at the account level.